Memory in the Claude app is a feature that Anthropic introduced on September 11, 2025, in a post titled "Bringing memory to Claude." With memory, Claude remembers the projects and preferences of a user and of that user's team, which removes the need to re-explain context and keeps complex work moving forward. The rollout started on the day of the announcement, and the first people to receive it were users on the Team and Enterprise plans.